**Q: Will our endpoint security agent see what Claude runs in the Cowork sandbox? And what IP address does that traffic come from?**

In Claude Desktop on Claude for Government, the sandbox is a local virtual machine that runs the shell commands and code from Cowork and from file analysis in Chat. Its traffic leaves from the device's own IP address. Process visibility is a different matter: endpoint security software installed on the device doesn't see processes inside the virtual machine. An agency on Claude Desktop 6.6395.1 or later for macOS or Windows has a beta option to run an approved vendor's EDR sensor inside the virtual machine. That sensor can send prompts, files, and Claude's responses to the vendor.